**Q: How do I attach an MCP server's tools after a conversation has already started, without touching `tools`?**

Send two beta headers: `inline-tools-2026-09-15`, which lets you define tools in an appended `role: "system"` message, and `mcp-client-2026-09-15` for the MCP connector. The second is available on the Claude API and Claude Models on Google Cloud (Anthropic managed).

With both in place, the `definition` inside a `tool_addition` block's `tool` can be an `mcp_toolset` instead of an ordinary entry with a name, description and `input_schema`. Only the toolset moves into the message. The connection details for the server remain in the `mcp_servers` field of the request, and the `tools` array stays as the first request sent it.